**Telling cited claims from connecting words in a Claude response**

To attach a reference to the right words of an answer, an application needs to know which words are backed by a document. With citations enabled, the Claude API divides the answer into several `text` blocks inside `content`. Linking phrases such as " and " can come in blocks that lack any citation data, so parsing code should allow for the field being absent. Supported claims such as "the sky is blue" are the blocks that carry a `citations` list.

```json
[
  { "type": "text", "text": " and " },
  {
    "type": "text",
    "text": "the sky is blue",
    "citations": [
      {
        "type": "char_location",
        "cited_text": "The sky is blue.",
        "document_index": 0,
        "document_title": "Example Document",
        "start_char_index": 20,
        "end_char_index": 36
      }
    ]
  }
]
```